**Worked example: a redeclaration error and an OAuth question in a Zoom App**

Suppose a developer building on the Zoom Apps SDK reports a "zoomSdk redeclaration" failure and also asks, "Do I use OAuth redirects?" The forum checklist in the Zoom Apps SDK skill of the partner-built Zoom plugin for Claude suggests how to handle both.

*Step 1: ask the routing questions.* The checklist puts three questions first. Which context is the app running in (`inMeeting`, `inMainClient`, `inWebinar`, `inImmersive` or another)? Is the SDK brought in by NPM import or by CDN? What does the Marketplace configuration contain for the domain allowlist, scopes and required capabilities? In this example the developer answers that the app runs `inMeeting` and loads the SDK from the CDN.

*Step 2: explain the redeclaration.* The loading style points to the cause. The CDN build already defines `window.zoomSdk`, so a declaration of this form collides with it:

```js
let zoomSdk = ...
```

The fix is to reference the existing global under a different name:

```js
const sdk = window.zoomSdk
```

Switching to an NPM import is the other remedy that the checklist gives.

*Step 3: answer the auth question.* The checklist groups "Do I use OAuth redirects?" with "How does In-Client OAuth work?" under the heading "Auth Confusion". Its answer pattern has two parts. First, explain In-Client OAuth (PKCE) together with the scopes that the app requires. Second, set it apart from REST API OAuth flows. Scopes were already part of the Marketplace question in step 1, so the developer's answer there feeds directly into this explanation.